The clean-data-xls skill in Anthropic's anthropics/financial-services repository opens with a scoping step. If the user gives a range, such as `A1:F200`, Claude is told to work on that range. If no range is given, it takes the full used range of the active sheet. Claude then profiles each column, detecting whether its dominant type is text, number or date and identifying outliers.